A warehouse inventory assistant built on Claude calls lookup tools more often than its developer would like, and it passes long arguments when it does. She runs it on a model where thinking is not active, so she assumes no setting for reasoning depth could help.

The effort parameter on Claude Platform does apply here. Effort acts on every output token in a response: the text and explanations, the tool calls with their function arguments, and the thinking whenever thinking is active. Since it isn't tied to thinking alone, it works whether or not thinking is in use.

Lowering the level leads to fewer tool calls, and the calls that remain are terser. In the Messages API she sets `output_config.effort` on the request, for example `output_config={"effort": "low"}` in the Python SDK. The cost is some capability, in exchange for faster and cheaper responses.